The test users of a Linked billing OAuth app matter until the app is live, because nobody else can link it during that period. A developer therefore adds the test customer's approver as a test user before attempting a link. Next comes linking and billing that test customer, followed by testing and publishing the app. Linked billing, which lets customers pay for a product's Claude usage through their own Claude organization, is part of the Claude Platform OAuth beta.